The memory tool's client-side design determines who secures the stored files. On the Claude API, Claude sends a `tool_use` block that requests an operation such as `view`, `create` or `delete`, and the developer's application runs every one of those requests against storage it controls. Safeguards are therefore the developer's responsibility. They include validating each path so it stays inside `/memories`, capping file sizes, and periodically deleting files that have gone unused for a long time.